An application built to process a single tool call per turn needs a way to keep Claude from requesting several in one response, which the Claude Messages API otherwise allows. The request can state a ceiling of one call per turn through its `tool_choice` object. In Python the value is `{"type": "auto", "disable_parallel_tool_use": True}`, and the key that sets the ceiling is `disable_parallel_tool_use`.